A bearer token with `expires_in` set to 3600 is what a server-side Zoom integration gets back in the example answer to a POST to `https://zoom.us/oauth/token` with `grant_type=account_credentials`:

```json
{
  "access_token": "eyJ...",
  "token_type": "bearer",
  "expires_in": 3600
}
```

The token itself sits in the `access_token` field. This sample is the Server-to-Server OAuth response given in the authentication reference of the partner-built Zoom plugin, found in Anthropic's knowledge-work-plugins GitHub repository.